An old nightly script at Priyanka's publishing company calls the Claude API over plain HTTP, with no SDK and no tracing headers. In the monitoring backend she finds entries from `claude-platform` that hang under nothing, and she wonders whether something is broken.

This is expected behavior for the Claude API's OpenTelemetry spans. A telemetry destination, the OTLP endpoint that an organization admin registers in the Console, covers every client in its workspace scope, SDK or not. The API joins its spans to a caller's trace by reading the `traceparent` header. When a request has no such header, the API still emits spans, but they start a new trace.

To see them under the script's own work, Priyanka can make the calls through the Claude SDK inside a span of her own, since the SDK sends `traceparent`. API spans are in beta and available on the Claude API only.